Your authorization server has to know which MCP server an agent wants before it issues a token, and it must confirm that the customer may use that server. Anthropic supplies the answer in the body of an `application/x-www-form-urlencoded` `POST`, shown with added line breaks:

```http
grant_type=urn%3Aietf%3Aparams%3Aoauth%3Agrant-type%3Ajwt-bearer
&assertion=eyJhbGciOiJFUzI1NiIs...
&resource=https%3A%2F%2Fmcp.example.com%2Fmcp
&scope=tickets%3Aread
```

The target, taken from your protected resource metadata, is the `resource` parameter. It travels beside `assertion`, which holds the workload authorization grant, the beta (by request) agent JWT of Claude Managed Agents.